**Sending a user to the browser from an MCP server**

Diego builds an MCP server for a travel-booking service. One step has to happen on a web page, and his workaround is to return a link as tool output with a note asking the user to copy it into a browser.

MCP URL-mode elicitation is the better fit. It lets a server ask Claude Code to open a browser-based flow. Claude Code 2.1.281 (September 23, 2026) added it on connections that use the 2026-07-28 MCP protocol, so Diego's server needs to connect on that protocol version. His server cannot always tell when the user has finished on the page, and the release covered that case: when the server has no way to confirm completion, Claude Code leaves no waiting dialog on screen.